When a Claude Managed Agents (beta) client receives `[{"type": "redacted"}]` as the content of an advisor consultation, the advice has not been lost: the agent still read it server-side, and only the client's view is withheld. A model that delivers advice this way is called a redacted advisor. The default advisor pick, Claude Opus 5.6 with model ID `claude-opus-5-6`, is one of them.